**Code review flagged `--format yaml` in a script of mine that reads session events from `ant`. It works today, so why the objection?**

Your reviewer is thinking about upgrades. In `ant` 2.17.0, the Anthropic CLI's `yaml` output for lists and streams changes shape and becomes one YAML list. A parser written for the output of an earlier release may therefore see a different structure once the machine moves to 2.17.0.

Scripts that consume `ant` lists or streams should read them as `jsonl`:

```sh
ant beta:sessions:events list --session-id session_01... --format jsonl
```

Sessions are a beta resource, which is why the command starts with `beta:`. The same advice covers any other list or stream that your script parses, such as `ant beta:agents list`.